A new engineer at a company that builds assistants for property managers tries a quick test prompt with the team's API key. The real customer traffic works, yet her bare test call to the Claude Messages API (`POST /v1/messages`) returns HTTP 403.

The body's `error.details.error_code` is `linked_billing_required`. Her organization can only send requests that are billed to a customer through Linked billing, and the error appears when a request bills no user profile at all, or bills a profile that is linked to the organization itself.

The fix has two parts. She sets `billing_policy.bill_to` to `"user_profile"`, and she names the customer's user profile in the `anthropic-user-profile-id` header. Doing only the first part produces a different error, `user_profile_required` (HTTP 400), because no profile is named to bill.